**`inferenceMaxTokensPerWindow`: what happens at the limit**

`inferenceMaxTokensPerWindow`, the token limit that a user can reach in third-party (3P) deployments, behaved differently from Claude Desktop v20.12914.0 (2026-12-31). Claude now finished the message it was writing and the steps in it, then stopped, so usage could go somewhat over the limit. It still stopped at once over SSH, in WSL, with a message waiting, or with work running in the background. The same version added `custom3p_token_limit_reached`, a record sent to the organization's OpenTelemetry collector when a user reached the limit, so that the organization's system could raise an alert.